**An annotated GitHub Actions workflow for Workload Identity Federation**

Workload Identity Federation (WIF) lets a GitHub Actions job trade a GitHub-signed identity token, a JSON Web Token (JWT), for a short-lived Anthropic access token. Here is a complete workflow, with notes on each part below it.

```yaml
name: Call Claude
on: push

permissions:
  id-token: write
  contents: read

jobs:
  call-claude:
    runs-on: ubuntu-latest
    env:
      ANTHROPIC_FEDERATION_RULE_ID: fdrl_...
      ANTHROPIC_ORGANIZATION_ID: 00000000-0000-0000-0000-000000000000
      ANTHROPIC_SERVICE_ACCOUNT_ID: svac_...
      ANTHROPIC_WORKSPACE_ID: wrkspc_...
      ANTHROPIC_IDENTITY_TOKEN_FILE: /tmp/gha-jwt
    steps:
      - uses: actions/checkout@v5
      - name: Fetch GitHub OIDC token
        run: |
          curl -sS -H "Authorization: Bearer $ACTIONS_ID_TOKEN_REQUEST_TOKEN" \
            "$ACTIONS_ID_TOKEN_REQUEST_URL&audience=https://api.anthropic.com" \
            | jq -r .value > "$ANTHROPIC_IDENTITY_TOKEN_FILE"
      - name: Run your script
        run: |
          pip install anthropic
          python your_script.py
```

**The `permissions` block.** GitHub hands identity tokens only to jobs that ask for them, and `id-token: write` is the request. It is declared alongside `contents: read`.

**The `env` block.** Four of the five variables are identifiers: the federation rule (`fdrl_...`), the organization (a UUID), the service account (`svac_...`) and the workspace (`wrkspc_...`). The workspace ID becomes mandatory when the rule covers multiple workspaces. The fifth variable is a path, and it tells the Anthropic SDK where the JWT will be.

**The fetch step.** The runner supplies both `ACTIONS_ID_TOKEN_REQUEST_*` variables. The request token travels as a bearer credential, the audience `https://api.anthropic.com` is appended to the URL as a query parameter, and `jq` extracts the `value` field from the response into the file.

**The script step.** Nothing in the YAML performs the exchange itself. An SDK client created without credentials swaps the JWT for an access token on its first request and keeps that token in a cache. Before the access token expires, the SDK refreshes it automatically, and every one of those refreshes reads the file again.